**My manager asked me to "set the limits" on our new Claude Platform workspace. Sounds like a single form. Anything I should clarify with her first?**

Ask which kind of limit she means, because a Claude Platform workspace has two: spend limits and rate limits. In the Claude Console, you set them on different pages, so configuring one kind doesn't take care of the other. If she wants both, plan on two stops in the Console, one page for the workspace's spend limits and another for its rate limits.

If she also has per-person caps in mind, note that the Claude Code workspace is the only workspace that supports per-user monthly spend limits.